**On call tonight and staring at this Claude API rejection. How do I read it?**

```text
messages.0.content.0: image dimensions 1920x1080 exceed the maximum image size of a model named on this request and would be downsized to 1456x819; scale the image to at most 1456x819 or set the image's oversized_image setting to "downsize"
```

Someone marked that image block with `"transformations": { "oversized_image": "error" }`, which rejects an image instead of resizing it. The message gives the image's current dimensions (1920×1080) and the size it would have been reduced to (1456×819). That target preserves the aspect ratio and is the largest size accepted by every model named on the request. You have two fixes: scale the image to at most 1456×819 and resend, or change the setting to `"downsize"` and accept automatic resizing.